**I really don't want to log in to a dozen sites all over again inside Claude's desktop browser. Is there a shortcut?**

Cookie import is the shortcut. It brings cookies and site data from another browser on your computer into Claude's built-in browser, the one in the desktop app's side panel, so sites open with you already signed in. Claude Team and Enterprise plans have cookie import on by default. The exception is an organization that has enabled HIPAA, where it remains off until an owner turns it on. Your organization can also block it, and in that case you won't see an import option and will need to sign in to sites directly.